Reviewing a draft, a regulatory affairs specialist finds that the secondary outcomes have methods listed but nothing on what the reported numbers will look like or which participants are counted. Section 9.4.3 of the FDA clinical protocol template in the anthropics/healthcare clinical-trial-protocol skill, from Anthropic, asks for three things the draft lacks.

The first is how results will be presented, for example adjusted means (least-squares means, LSMEANS) with standard errors, odds ratios with 95% confidence intervals, prevalence rates, or number-needed-to-treat. The second is how assumptions required for certain analyses will be checked, with proportional hazards, transformations or, when appropriate, nonparametric tests as examples. The third is the population analyzed, taken from Section 9.3, Populations for Analyses, which describes datasets such as Intention-to-Treat (all randomized participants) and Per-Protocol. He returns the draft with those three requests.